**Finance asked for a spending ceiling after the session was already live. Options?**

*It's a Claude Managed Agents session with dynamic workflows on. Is run spend even covered by a budget?*

Workflow runs are covered: a session budget in Managed Agents (beta) caps the session's spend with its runs included. Timing is the obstacle. The budget has to be set when the session is created, and it can't be added to a session that already exists, so the live one can't get a cap. Set it on the next session you create.

Check the unit when you do. `max_list_cost.amount` is in cents:

- `"500"` is $5.
- `"25000"` is $250.00, not $25,000.

To turn finance's dollar figure into the amount, multiply it by 100.